**Google Cloud API or scoped API: diagnosing a 403 in Claude Tag**

Cloud Storage and other Google Cloud APIs accept the OAuth scope that Claude Tag's federated agent access requests. A 403 from one of them on a federated request therefore isn't a scope problem. Check the IAM permission of the connected identity, or the VPC Service Controls perimeter. The Google Drive, Calendar, and Gmail APIs are the opposite case: each needs an OAuth scope of its own, so a 403 from them is caused by the scope.